Typing `curl` headers under pressure worries the lead developer of a plant-care reminder app, who would rather stop a misbehaving notification agent by clicking a button.

The console on a self-hosted Claude Managed Agents server can do that, under conditions. It must show risk detection, and the agent must be neither archived nor already paused. If those hold, she opens the agent under **Agents**, checks the ID in the URL to be sure it is the right one, clicks **Pause agent** and confirms.

The click is an alternative to the HTTP request `POST $ANTHROPIC_BASE_URL/v1/agents/{agent_id}/pause`, which remains the route when the console doesn't show risk detection. Either way, the pause ends the sandboxes of the agent's sessions, idle ones too, and unpausing doesn't restore their processes, logs or files outside a `/workspace` volume.